**Is there a way to work with SurveyMonkey from inside Claude?**

Yes. SurveyMonkey has a plugin listing in the Claude marketplace at claude.com/marketplace/plugins/surveymonkey, with the summary line "Design surveys, collect responses, and analyze results" and an "Add to Claude" link. According to the listing, users can build surveys, analyze responses and uncover trends in SurveyMonkey directly from Claude. The listing describes the aim as turning feedback into clear next steps "without leaving your workflow." Those three activities, designing, collecting and analyzing, are reflected in the tools that the plugin lists, such as `create_survey` for design, `create_weblink_collector` for collection and `get_response_summary` for analysis.